**Q: Can someone give me a copy-paste curl command to hold one Claude Enterprise teammate to $500 a month?**

Call the Claude API's beta Set Spend Limit method, `POST /v1/organizations/spend_limits`, with a `user` scope:

```bash
curl https://api.anthropic.com/v1/organizations/spend_limits \
    -H 'Content-Type: application/json' \
    -H 'anthropic-version: 2026-10-21' \
    -H "Authorization: Bearer $ANTHROPIC_API_KEY" \
    -d '{
          "amount": "50000",
          "scope": {
            "type": "user",
            "user_id": "user_01WxYzAbCdEfGhJkMnPqRsTu"
          },
          "period": "monthly"
        }'
```

Replace `user_id` with your teammate's tagged ID. The amount is a string in the billing currency's minor unit, so `"50000"` is $500.00 when you are billed in USD. If this member already has a monthly limit, the request overwrites it in place. The `user` scope is for Claude Enterprise organizations, and a Claude Console organization that sends it receives HTTP 400.